Devesh, a platform engineer at a game studio, expected every safety review in his gateway logs to name one model. Some of them went to whichever model the developer was chatting with.

His studio uses Claude Desktop on 3P in Auto mode, where Claude Code's built-in safety check reviews actions when the provider doesn't. That check uses Claude Sonnet 5 by default, although some sessions use a different model. It sends Claude Code's ID for Sonnet 5, such as `claude-sonnet-5` on a gateway or `us.anthropic.claude-sonnet-5` with the region's prefix on Amazon Bedrock. The check can use the session's own model in two cases: when `inferenceModels` is set without that exact ID, or when the check's first request in a session fails. Devesh should see whether his `inferenceModels` list contains the exact ID.